**Changing an organization's Compliance Settings through the Claude API**

When an organization's Compliance Settings need to be modified rather than read, the Claude API's beta organization endpoints provide a POST call for the job. No separate URL is involved: one path serves both retrieval and modification.

```
GET  /v1/organizations/compliance_settings
POST /v1/organizations/compliance_settings
```

The first line fetches the settings. The second line is the operation that the API reference names Update Compliance Settings, described there as "Update your organization's Compliance Settings."